**Baseline pass rate 80%, ceiling 100%, noise about ±7 points. We'd ship a new Claude prompt for a 3-point gain. Good to go?**

Not yet. Put the noise floor (the half-width of the paired-difference 95% confidence interval, your ±7) next to two numbers:

- **Headroom**, which is ceiling minus baseline. Yours is 20 points.
- **The smallest improvement you would actually ship on.** Yours is 3 points.

If the noise floor exceeds either one, the eval lacks the resolution for the decision. You pass the first comparison, since 7 is below 20, but fail the second, since 7 is above 3. An eval can also fail the other way: with a 95% baseline the headroom would be 5 points, again under the noise floor.